A maximum expiration policy is a limit that an organization can have on how long its Claude Developer API keys last. When one is in place, the Claude Console changes the expiration options shown at key creation. Presets and custom dates are both held to the policy's maximum, and the **Never** option isn't offered.